Server-side tools in the Claude API run on Anthropic's infrastructure, and web search and web fetch belong to that group. The developer's part ends with listing the two definitions in `tools`. From there, Claude handles the queries, the fetching of pages and the processing of results automatically, with nothing to execute on the client.

```json
{
  "tools": [
    { "type": "web_search_20260318", "name": "web_search" },
    { "type": "web_fetch_20260318", "name": "web_fetch" }
  ]
}
```